**I run a sales team, and a colleague of mine administers our Supersei workspace. Is there anything in the Claude connector aimed at the two of us, or is it all for reps?**

Both roles are covered by the Supersei CRM connector. As a manager, you get three kinds of ready-made review: standup, end-of-day and weekly. Your admin colleague can use Claude to manage the structure of the workspace, which the marketplace listing spells out as pipeline stages, custom fields, scoring rules, roles, users and workspace settings. Claude inherits the role of whoever is signed in, so it sees your team when working for you and the organisation when working for the admin.